`SendMessage` is the tool Claude uses in Claude Code to resume a subagent. Claude puts the agent's ID or its name in the tool's `to` field. The tool works without agent teams being enabled. Agent teams are required only for structured team-protocol messages, of which `shutdown_request` and `plan_approval_response` are examples.